Disabling `bash` or mounting the memory path read-only will keep an agent from changing the local memory files it reads in a self-hosted Claude Managed Agents sandbox. Either measure addresses the same gap, which is that shell commands can rewrite the working copy under `/mnt/memory/`. Marking the memory store `read_only` does not close that gap, because its protection is against upload and leaves local edits possible.